`/stickers`, `/radio`, the spinner tips and words that ship with Claude Code, example prompts and the tab title's mark became dependent on built-in plugins in version 2.1.333 (November 30, 2026). Each needs its plugin running. Tips from `spinnerTipsOverride` and words from `spinnerVerbs` are the exception and still show. The release also changed the message for a command whose built-in plugin is off or not running, so that it names the plugin the way `/plugin` lists it.